**Recording tool activity in an eval transcript**

Tool calls and their results get turns of their own when a Claude-powered app's conversation is saved during `/claude-api hillclimb`, the repeated change-and-rescore eval loop. They use the roles `tool_call` and `tool_result`, alongside `system`, `user` and `assistant`. Every turn has `role` and `content` and may add `thinking` or `name`. The conversation is kept verbatim as a JSON list, and the first repetition of `case_17`, for example, is written to `traces/case_17_rep0.json`, following the pattern `traces/<id>_rep<k>.json`.